Hana is writing instructions for her Claude Code plugin and needs to refer to one of its server's tools. The short name from the server's own code is all she has, and she suspects that Claude Code knows the tool by something longer.

She is right. Tools provided by a plugin's Model Context Protocol (MCP) server are automatically prefixed. The plugin-dev toolkit's mcp-integration skill gives the format:

```
mcp__plugin_<plugin-name>_<server-name>__<tool-name>
```

Double underscores follow `mcp` and come before the tool name, while single underscores join `plugin`, the plugin name and the server name. In the skill's example, with plugin `asana` and server `asana`, the full name is:

```
mcp__plugin_asana_asana__asana_create_task
```

Hana fills in her own plugin, server and tool names in the same positions to get the full name.